**Smart reports and in-app surveys compared**

Anthropic presented smart reports and in-app surveys, together with pooled group budgets (one shared budget per team, set by admins), as Claude Enterprise tools for expanding the work Claude unlocks to every team. The first two examine that work from different directions.

| | Smart reports | In-app surveys |
|---|---|---|
| Role | Show what the work is and where it happens | Capture members' feedback |
| Raw material | A sample of the team's transcripts | Members' answers to questions |
| How the picture forms | Claude analyzes the sample and groups work into workstreams | Members describe the work in their responses |
| Focus | What a team gets done with Claude and what it costs | Value, in the default questions |

A smart report begins with three choices: a team, a date range, and the products to cover. It goes beyond describing work and cost by showing how to turn that work into repeatable workflows that the rest of the organization can adopt.

A survey relies on asking. Its four default questions cover the most valuable recent thing someone did with Claude, how Claude changed the time the work took, the use of Claude a teammate should copy, and what would break or slow down first if access disappeared tomorrow. The third question overlaps with the report's goal of spreading what works, but the answer comes from a person.

One boundary applies to the reports. Anthropic says they help admins understand adoption and inform investment planning, and that they aren't for evaluating individual performance or making employment decisions.